Henrike keeps the books for a one-person design studio. On the owner's Claude Pro invoice she finds a line that she can't categorize, labeled "Applied balance", and she is unsure whether to record it as an extra fee or as a promotional price cut.

Neither entry would be right. On an invoice for a Claude Pro, Max, or Ultra plan purchased on the web, "Applied balance" means that a credit already on the account was used to pay part or all of the invoice. It is not a new charge, and it is not a discount on that invoice.

Such a credit can come from a mid-cycle plan change that left excess value from the old plan. Henrike can treat the line as payment from existing credit. The "Amount due" line, the total minus the applied balance, shows what the payment method was charged.